**We're a Go shop using Claude Managed Agents. Is there a built-in helper that executes custom tool calls, or is that Python-only?**

Go has one. The SDK's session tool runner can run custom tool calls for you in Python, TypeScript and Go. It skips denied and closed calls, serves subagents, reconnects, and retries its sends.

Give it every custom tool that this client answers. On a cloud environment, never give it the agent toolset, because the sandbox's commands would also run on your machine. A call gets 325 seconds, which Go's `ToolTimeout` changes. For a client that real users depend on, use the runner if no call needs approval. With `auto` or `always_ask`, start from the reference custom tool loop for Python or TypeScript. A tool that was running when the process died runs again, so make tools safe to repeat.